Claude-issued managed authorization is the option admins pick to enable plugin auto-connect, the Claude beta announced on November 3, 2026 that connects members with a matching email to a plugin at login. Developers who build plugins can add support for it. The requirement on their side is that the plugin's MCP server accepts Claude as a trusted issuer.